# Reporting tool failures to Claude with `is_error`

An application that gives Claude tools through the Claude API runs those tools itself. Claude requests a call by returning a `tool_use` content block with a tool name, a unique `id` and a structured `input`; the application executes the tool and replies with a `tool_result` block. Tools fail in ordinary ways: a calendar API rejects an event that has too many attendees, or a date arrives malformed. The application should not crash in these cases. It should send the error message back in a `tool_result` block marked `is_error: true`.

A failed result has the same shape as a successful one. Each has `"type": "tool_result"`, a `tool_use_id` equal to the `id` of the `tool_use` block being answered, and `content`. For a failure, `content` holds the error text, and the `is_error` flag is the only difference. In Python, where `block` is the `tool_use` block:

```python
# Success
{"type": "tool_result", "tool_use_id": block.id, "content": json.dumps(result)}

# Failure
{"type": "tool_result", "tool_use_id": block.id, "content": str(exc), "is_error": True}
```

Given the flag and the message, `claude-opus-5-6` has three ways to continue: retry the call with corrected input, ask the user for clarification, or explain the limitation. Suppose a user asks for an all-hands meeting with 15 invitees and the `create_calendar_event` tool fails with "Too many attendees (max 10)". The model can tell the user that the calendar allows only 10 attendees per event, then offer to split the meeting into two sessions or ask which 10 people to prioritize.